`npm run sentry-login` is the fix for a failed token refresh in the Sentry autofix quickstart (`managed-agents/sentry-autofix`). It archives the old vault credential and stores a new one:

```bash
npm run sentry-login
```

Anthropic's refresh of the Sentry token stops working in three situations: someone revokes the grant in Sentry, the Sentry session behind it lapses, or Sentry rejects the refresh token. The next Managed Agents session then fails with `mcp_authentication_failed_error`, and any webhook that has been registered receives `vault_credential.refresh_failed`.